Haiku 5.5 is a good fit for subagents that perform simple lookups on the Claude API, because it is fast. A subagent is a separate request that handles one piece of a task for the main agent, such as counting prior claims in a claim record. A subtask that needs greater judgment may call for a larger model than Haiku 5.5. Even then, the latency effect is expected to point in the same direction, since part of the gain comes from running subagents in parallel and not only from the model's speed.